**Q: I'm about to open the WPF sample described in the Zoom plugin's Windows Video SDK guide. How is it split up?**

There are two projects. The UI Integration Guide for Zoom Video SDK Windows, part of the Zoom plugin in Anthropic's knowledge-work-plugins repository, places the WPF sample in the `videosdk-windows-dotnet-desktop-framework-quickstart` folder. The first project, `ZoomVideoSDK.Wrapper`, is the C++/CLI bridge between C# and the native C++ SDK, and it contains `ZoomSDKManager.h` and `ZoomSDKManager.cpp`. The second, `ZoomVideoSDK.WPF`, is the C# WPF app itself. The wrapper project is not specific to WPF: the WinForms sample in the same quickstart folder shares it.